Every night a real-estate listing site starts an agent run that rewrites property descriptions, and every morning the server that executed the commands wipes its working folder. The developer assumed that this cleared the whole record of the run, and is surprised that last month's conversations still exist.

Each run is a session in Claude Managed Agents, which is in beta. Sessions are stateful resources, and their transcripts persist until you delete them. The self-hosted worker, the process on the site's server that claims a session and runs its tool calls, uses a local working directory such as `/workspace`. Emptying that directory removes local files; the transcript remains until it is deleted.

If the developer wants old runs gone, the nightly job needs a step that deletes them explicitly. Managed Agents is also not eligible for zero data retention, except for self-hosted Managed Agents under Legacy ZDR.